**Hardening settings on the `cloudflared` and `mcp-proxy` services**

`cloudflared` and `mcp-proxy` are the two tunnel services in the reference manual-flow Docker Compose file for MCP tunnels on Claude Platform (research preview). Both use images pinned by SHA-256 digest and carry the same block of settings, which runs them as non-root on a read-only filesystem, disables privilege escalation, drops all Linux capabilities, and sets restart, shutdown and log rotation behavior:

```yaml
restart: unless-stopped
user: "65532:65532"
read_only: true
security_opt:
  - no-new-privileges:true
cap_drop:
  - ALL
stop_grace_period: 30s
logging:
  options:
    max-size: "10m"
    max-file: "3"
```